**Q: We reach Claude through our cloud provider. A teammate needs access, so I figured I'd invite her in the Claude Console. Right place?**

Look at your cloud account instead. When Claude is used on a cloud platform, the question of who can use it is decided by that cloud account's own access controls, such as identity and access management (IAM).

In practice, your teammate gets access when the cloud account's controls permit her to use Claude, so the person to ask is whoever administers IAM or the equivalent controls there. For the setup details, check Anthropic's page for your specific platform. Those pages are listed on the Claude API overview page under "Claude API versus cloud platforms."